**Glossary: the parties and settings in workload authorization grants**

**Workload authorization grants (WAG).** A beta part of agent identity in self-hosted Claude Managed Agents. The server gets an OAuth access token for each agent, replacing one that you supply, so agents can call MCP servers that an authorization server protects.

**Authorization server.** The party that sets access limits. It has that job because, by default, any caller with a role on your server can create agents and vaults and thus select the scope. A rule broader than a single agent lets additional agents in.

**MCP server.** The recipient of the tokens. It can use or forward each one, or write one into a tool result that enters the session history, so list only those whose operator you trust.

**Session participant.** Anyone able to start or message an agent's sessions. That person uses the agent's access.

**`mcp.allowed_hostnames`.** The settings file list that gains the host and port of the MCP server, the authorization server, and the token endpoint, alongside existing entries.

**`agent_identity.wag.authorization_servers`.** Where the authorization server is listed:

```yaml
mcp:
  allowed_hostnames:
    - mcp.example.com:443
    # The issuer URL and the token endpoint share this host
    - login.example.com:443
agent_identity:
  # Keep your own issuer and signing key settings here
  wag:
    authorization_servers:
      - issuer: https://login.example.com
        # client_id: cma-deployment-1
        urls:
          - https://mcp.example.com/tickets
```

**`client_id`.** Commented out above; set it if the authorization server requires a client.

**`urls`.** With Keycloak, limited to one MCP server's full URL.

**`agent_identity.direct.audiences`.** A setting that must contain no token endpoint, because an MCP server could present an agent token to that endpoint as a grant.